The third time you paste the same playbook or multi-step procedure into a Claude Code chat, it is time to store it. Likewise, retyping one prompt whenever you begin a certain task means it should become something you can invoke by command. Both cases lead to a skill, user-invocable in the case of the prompt. Skills hold repeatable tasks and reference material, from a deployment checklist run with `/deploy` to endpoint patterns for an API.